To save on requests, a developer at a trade-show exhibit company glues a venue contract and all of its appendices into one huge prompt for Claude Haiku 5.5. The per-token cost of those calls comes out well above what the short contracts cost.

Claude Haiku 5.5 has two sets of prices on the Claude API, and the length of the prompt decides which applies. The dividing line is 100,000 tokens.

| Prompt length | Input, per million tokens | Output, per million tokens |
| --- | --- | --- |
| At or under 100,000 tokens | $0.10 USD | $0.50 USD |
| Over 100,000 tokens | $0.50 USD | $2.50 USD |

The higher row is called long-prompt pricing, and it is five times the lower row for both input and output. A prompt of exactly 100,000 tokens still gets the lower prices. Token counting with the `claude-haiku-5-5` model shows which side a given contract falls on.